Luis, a recruiter, is already signed in to his job board in Chrome. When he asks Claude to review postings in a Claude Desktop on third-party (3P) task, the web pane shows the job board's login page, and he wonders whether he must sign in for every task.

That pane is the built-in browser. Its sign-ins and cookies stay in the app's own browser storage on the device, separate from his other browsers, so his Chrome sign-in doesn't carry over. He signs in to the job board in the **Browser** pane, and tasks then keep that sign-in and its cookies.

They stay until he clicks **Clear browsing data** in the pane's menu. The app also deletes them if he signs out of Claude Desktop and it can't tell from the sign-in who he is, for example with AWS SSO or an API key.